Halfway through converting a publisher's backlist of manuscripts into ebooks, an agent running on a low-cost Claude model starts splitting chapters in the wrong places and never stops to rethink. Its developer wishes it could ask a smarter colleague, then carry on.

Claude Platform's advisor tool (beta, header `advisor-tool-2026-03-01`) provides that. The faster, lower-cost model doing the work is called the executor. While it is still generating, it can consult a higher-intelligence model, called the advisor, for strategic guidance. The advisor reads the conversation and produces a plan or a course correction, and the executor then continues the task itself.

In the Messages API, the developer keeps the executor as the request's `model` and adds this entry to `tools`:

```python
{
    "type": "advisor_20260301",
    "name": "advisor",
    "model": "claude-opus-5-6",
}
```

A `claude-sonnet-5` executor with this `claude-opus-5-6` advisor is one valid pairing.